**Class name and fields for approving or rejecting a paused tool call? Claude Managed Agents, Anthropic Java SDK.**

Use `BetaManagedAgentsUserToolConfirmationEventParams`, which lives in `com.anthropic.models.beta.sessions.events`. The builder takes two values. `.toolUseId(...)` identifies the paused call, and you set it to the `id()` of the tool-use event. `.result(...)` carries the verdict, either `BetaManagedAgentsUserToolConfirmationEventParams.Result.ALLOW` or `Result.DENY`. Here a call taken from a stream event gets rejected:

```java
import com.anthropic.models.beta.sessions.events.BetaManagedAgentsUserToolConfirmationEventParams;
import com.anthropic.models.beta.sessions.events.EventSendParams;

var call = event.asAgentToolUse();
client.beta().sessions().events().send(session.id(), EventSendParams.builder()
    .addEvent(BetaManagedAgentsUserToolConfirmationEventParams.builder()
        .toolUseId(call.id())
        .result(BetaManagedAgentsUserToolConfirmationEventParams.Result.DENY)
        .build())
    .build());
```

Swap in `Result.ALLOW` to let the tool run. Send this for calls whose evaluated permission is `ASK`, because those are the ones waiting for your decision.